An assistant professor of neuroscience, Paolo, is drafting a grant alone. The literature review eats his evenings, cross-checking findings across databases eats his weekends, and little time remains for fresh ideas.

Research scientists and academics are among the people the ToolUniverse integration for Claude is intended for. They can use it to accelerate hypothesis generation, automate literature reviews, and perform complex multi-database analyses. It also helps them scale research capabilities to emerging experimental and AI-human collaboration platforms. The library of 600+ vetted scientific tools behind it includes literature sources such as PubMed and Europe PMC and databases such as UniProt and Ensembl.

Paolo installs the ToolUniverse desktop extension from inside the Claude Desktop App. ToolUniverse is open source under the Apache License 2.0, which allows free access to all its features.